Key and workspace filters in Claude Platform's Usage and Cost Analytics API, written `api_key_ids[]` and `workspace_ids[]`, limit a read to the listed API keys or workspaces on both the `/usage` and `/cost` endpoints. They separate a project's numbers only when that separation already exists, meaning the project has a key or workspace of its own. If several projects call Claude with one key, their traffic is blended under it and filtering by that key returns the blend. In that case, per-project keys or workspaces are a prerequisite for measurement.